**Sizing each clear of old conversation content**

When older content is cleared from a lengthy Claude API conversation, the prompt cache starts over from that point. A clear that drops only a little still triggers this restart, so enough should be removed at once to justify it. Because the model no longer sees the cleared material, recall has to be verified with an eval. The feature that performs these clears, working on the server, is context editing.